# Troubleshooting Claude Code: waits, missed connections and gateway caching

**Requests fail with `AWS default-chain credential resolve timed out`.** Claude Code waits a limited time for the AWS default credential provider chain to produce credentials, `60000` milliseconds by default. The limit applies on Amazon Bedrock, Claude Platform on AWS and the Mantle endpoint. When a step legitimately needs longer, such as a browser-based SSO sign-in with MFA through a wrapper like `aws-vault`, raise `CLAUDE_CODE_AWS_CHAIN_RESOLVE_TIMEOUT_MS` (v2.1.207 or later).

**File lookups wait on the automounter.** Claude Code searches the folders above the working directory for files such as `CLAUDE.md`, skills and `.mcp.json`. If those lookups stall on your automounter, list the automount roots to skip in `CLAUDE_CODE_AUTOMOUNT_ROOTS` (v2.1.323 or later). Each entry must be an absolute path containing no symlink. The separator is `:` on Unix and `;` on Windows.

**The IDE doesn't connect under tmux.** Claude Code normally connects by itself when launched in a supported IDE's integrated terminal, but tmux can obscure the parent terminal and defeat auto-detection. `CLAUDE_CODE_AUTO_CONNECT_IDE=true` forces a connection attempt, and `false` prevents the automatic connection. The variable wins over the `autoConnectIde` global config setting.

**A gateway caches on the request body and Claude Code is older than v2.1.181.** On those versions the attribution block at the start of the system prompt included a per-request token on custom base URLs and Microsoft Foundry connections. Set `CLAUDE_CODE_ATTRIBUTION_HEADER=0` to omit the block. The same advice covers gateways that forward to a third-party provider and direct Microsoft Foundry connections on those versions.

```bash
export CLAUDE_CODE_AWS_CHAIN_RESOLVE_TIMEOUT_MS="180000"
export CLAUDE_CODE_AUTOMOUNT_ROOTS="/net:/auto"
export CLAUDE_CODE_AUTO_CONNECT_IDE="true"
claude
```